**Which Claude Security projects are charged at token cost after the move?**

In the new Claude Security experience (beta, Enterprise plans), continuous monitoring means that Claude reviews all the code in a project and keeps reviewing it. It is charged at token cost. How a project from the earlier version reached the new experience determines whether charges started by themselves.

| Earlier state | What happened | Charges |
| --- | --- | --- |
| Moved, no active scan schedule | Arrived paused | Token cost once scans are resumed |
| Moved, schedule on | Normally began continuous monitoring by itself within a day or two | Token cost |
| Not moved | The move has ended; a new project can be created for its repositories | Setup and scans at token cost |

**Starting a paused project.** The owner, or anyone with the Full role on the project, clicks "Resume scans". That person needs access to the repository. Resuming switches on continuous monitoring.

**Stopping a running project.** The owner or anyone with the Full role clicks "Pause scans" in the project's menu.

**An exception to check.** Some projects with a schedule on arrived paused instead, for instance when another project already covers the same code. A former schedule is no proof that monitoring is running.

**Checking through the API.** In the Claude Security API, a paused project has the status `paused`. Look projects up by their new IDs, because moved projects and findings received new ones and are dated at the move, which can make an importing tool see them as new.

**Recreating a project.** A new project holds no findings from the earlier version.